# Design note: what our Chat Completions gateway records for billing disputes and escalations

Our gateway calls the Claude API's `/v1/chat/completions` endpoint and bills customers through linked billing (Claude Platform OAuth, beta). This endpoint doesn't send the specific error code, so the log has to hold enough to reconstruct a failure.

**Per refused request:** the HTTP status, `error.code`, the whole `error.message` and the `x-request-id` header.

**Per stream:** whether `[DONE]` arrived, and the final `data:` line. A reply cut by `linked_organization_billing_unavailable` keeps status `200`, ends with a `data:` line that holds an OpenAI error object with `billing_error` in `error.code`, and has no `[DONE]` after it.

**Per cut request:** which steps had finished. If a customer asks why a failed request cost anything, this answers it. A finished step, such as Claude's turn before a web search, is charged to the customer, and the cut reply is charged to no one.

**Per `403`:** the credential used and our authentication setting. The `403` errors look alike on this endpoint, so we follow every entry that fits. For `user_profile_not_billable`, the order is the request's credential, then the operator-only authentication setting (when it's off, a service account alone can't bill a customer), then the customer's organization. Support staff don't suggest linking again until they have found the cause, because relinking the same organization can resolve only the operator-only authentication case.

**Escalation.** When the customer shows as **Linked** and the request is correct, the remaining cause is visible only to Anthropic. The logged request ID goes to Anthropic support, or to an Anthropic account team where there is one.